A coffee roaster's merchandise planner must flag items whose sales are speeding up, where an average hides the risk. Interleaved thinking, Claude Platform's thinking between tool calls, fits. It is on by default in the Messages API on models such as Claude Opus 5.6.

A made-up case asks whether MUG-7 sells out before a reorder lands. `get_record` returns a stock of 140 and weekly sales of 20, 35 and 61. An agent that thinks once calls `get_record` for supplier SUP-2 at once, learns the lead time is 2 weeks, and says stock should last.

The interleaved agent first notes that sales are climbing, so an average would be too low, and makes the same call. It then reasons that 2 weeks of this growth need more than 140 units, and answers that a sell-out in the second week is likely.